A platform engineer named Tomasz is writing a Claude Code mod with a handler that fires while Claude is busy on a task. When the handler spots a problem, he wants it to line up a follow-up request, and out of habit he writes `await` in front of the call.

The `await` should be removed. In the Claude Code mods API, `$.prompt.submit` holds off until the session is idle, then starts a new turn, and it resolves at the moment that turn starts. A handler running in the middle of Claude's work would therefore be waiting on a promise that cannot resolve until that work is over. Tomasz makes the call and lets the handler continue:

```javascript
// Not awaited: this handler runs while Claude is working
$.prompt.submit({ text: 'Re-run the migration check.' })
return next(e)
```

The rule applies to any handler that runs while Claude is working.